Catching production-breaking bugs, business logic issues and security vulnerabilities before code ships is the stated purpose of one code review plugin in the Claude marketplace. The review is AI-powered and is available from within Claude Code itself. That plugin is Optibot Code Review, and the description of what it catches is the claim made by its own marketplace listing.